**What the Verified tier says about a ClickHouse plugin for Claude**

Whether Anthropic has confirmed who made a plugin is shown in Claude's marketplace by a field called the developer tier. A plugin marked Verified comes from a developer whose identity Anthropic has verified. One plugin holding this tier is the collection of ClickHouse rules for schema design, query optimization and data ingestion that is listed under the name ClickHouse Best Practices.